A freelance programmer already has a Win32 window for a book club app, and she wants the meeting video to sit inside it on a dark backdrop.

The Zoom Meeting SDK for Windows puts video in a video container, `ICustomizedVideoContainer`, which the Custom UI manager creates within the app's window. The code first reads the window's client area with `::GetClientRect`, then passes the window handle and that rectangle to `CreateVideoContainer`. The Custom UI Video Rendering example in the Zoom plugin, part of Anthropic's knowledge-work-plugins repository, next attaches a listener, shows the container and sets its background color:

```cpp
RECT rc;
::GetClientRect(hMyWindow, &rc);
err = pCustomUIMgr->CreateVideoContainer(&pVideoContainer, hMyWindow, rc);

pVideoContainer->SetEvent(&myVideoContainerEventListener);
pVideoContainer->Show();
pVideoContainer->SetBkColor(RGB(30, 30, 30)); // Dark background
```

Here `hMyWindow` is her window, and `RGB(30, 30, 30)` gives the dark background she wanted.